The README of the ruby-lsp plugin for Claude Code gives two ways to install the Ruby language server and marks the gem route as recommended. It takes a single command:

```bash
gem install ruby-lsp
```

The other route that the README describes goes through Bundler and the project's Gemfile.